A customer with a new electric car starts a support chat and is warmly welcomed by Claude. Questions about insuring the vehicle get accurate, informative answers that include source links. An off-topic question prompts Claude to explain that unrelated subjects are not something it discusses, and to return the chat to car insurance. Later follow-ups are answered, next steps are explained, and Claude wraps up. This planned sequence is the sample ideal chat interaction in the Claude customer support agent guide.